Whether a law school clinic takes a case stays a human decision under Anthropic's legal-clinic plugin: it rests on the student's analysis and the professor's judgment. Claude's stated role in intake is to speed up gathering and structuring information, with the lawyering left to people. What the student and professor receive is a formatted case summary marked with an AI-assisted label and containing verification prompts and supervision routing; the student analyzes it and the professor reviews it. This division of work is set out in the `/legal-clinic:client-intake` skill in the anthropics/claude-for-legal repository.